**Which admin-side settings stop a plugin from being added to a Claude Tag Bundle?**

Four settings make the Claude Tag API (beta, Claude Enterprise organizations only) answer `400` with `plugin_not_available`:

1. A group of members has its own installation setting for the plugin.
2. An administrator set the plugin itself to `not_available`.
3. The plugin has no organization-wide setting, and an administrator set its marketplace's default to `not_available`.
4. Your organization turned skills off in claude.ai. Plugins that Anthropic publishes for Claude Tag are exempt from this one.

Seeing `not_available` isn't proof of a block, though. The value also appears when nobody ever chose a setting, and in that case you can still add the plugin.